**Why an empty open Fusion document is left alone**

Whatever document is open in Fusion belongs to the user, and this holds even if it contains nothing. For that reason Claude is instructed not to model in it, nor in any customer file or existing model. A fresh document is created instead, taking its name from four things: the inquiry, the line, the part and the revision. This is the opening step of the drawing-based path C2 build in rfq-to-quote, a skill in the Claude for Manufacturing plugin.